To see which variables a message template has, Claude can retrieve the template by its ID or its name through the Sent connector, a messaging connector for SMS, WhatsApp and RCS. Searching works on three attributes, namely name, status and category, and templates that are unused can be deleted. Four tools in the Sent connector cover templates: `templates.get`, `templates.get_by_name`, `templates.list` and `templates.delete`.